A desktop more than 1920 wide or more than 1200 tall is turned away at connection time by Anthropic's sample VNC driver for Claude's computer toolset. Bigger screens may have to be scaled to fit the model's image limits, with coordinates then converted back, and this driver includes no such step: screenshots go out unscaled. Resizing the screen mid-connection is unsupported as well. The driver in question is `vnc_computer.py` / `vnc-computer.ts`, the example in the Computer Toolset Quickstart.